Sofia's Model Context Protocol (MCP) server answers every failed suggestion request with an empty list. A client developer complains that he cannot tell a misspelled prompt name from a crash in her lookup code.

For completion, the feature that suggests argument values through `completion/complete`, MCP servers SHOULD return standard JSON-RPC errors in common failure cases. The code `-32601` (method not found) applies when the capability is not supported. The code `-32602` (Invalid params) covers two cases: an invalid prompt name and missing required arguments. The code `-32603` (Internal error) is for internal errors. With these in place, Sofia's server returns `-32602` for the misspelled prompt and `-32603` when her lookup code fails, and the client developer can react differently to each.